**Q: In what order should I go about building and running a Zoom Rivet app? I keep jumping between the code and the Marketplace settings.**

The Zoom plugin's rivet-sdk skill sets out a lifecycle of eight steps:

1. Select the module or modules you need.
2. Pick the auth model for each module.
3. Configure the client options.
4. Register listeners.
5. Start the server or servers.
6. Wire up the Marketplace subscriptions.
7. Process API calls and events.
8. Operate and upgrade the app.

In this ordering, the Zoom Marketplace subscription work comes sixth, after the servers are started, and choosing the auth model comes right after choosing modules, because the auth model in Rivet depends on the module.